Someone has sent a solo practitioner a loose bundle of files, and she wants them in date order before any matter has been opened. Can she do that without going through intake? With the `/chronology` skill in Anthropic's claude-for-legal repository, she can. The conflicts gate, which makes Claude refuse a matter missing from `_log.yaml`, belongs to `--matter` mode. The production-focused `--documents` mode is exempt when it runs against an ad-hoc document set that has no matter slug.

The exemption carries a condition. The skill says that outputs from such a run should be treated as pre-matter research, and that they should not be filed as if they were matter work product. She can get her timeline, but she has to keep it in that preliminary status.